Referees at an amateur hockey league ask a Rust-built assistant about penalties between periods. The league's full rulebook sits in the instructions of every request, unchanged all season, and the developer wants to mark exactly that text as reusable.

Prompt caching in the Claude API does this with a breakpoint, a marker set on a content block. In the Rust SDK (the `anthropic` crate, in beta), wrap the system prompt in a `TextBlockParam`, call `.cache_control(CacheControl::ephemeral())` on it, and give it to the system setter as an array:

```rust
use anthropic::types::messages::{CacheControl, TextBlockParam};

let system = TextBlockParam::new(long_system_prompt).cache_control(CacheControl::ephemeral());
let message = client.messages().create(params.system([system])).await?;
```

`long_system_prompt` holds the rulebook. The block form is what carries the marker, which is why the code passes `[system]` in place of a string like `params.system("Be brief.")`.